**Q: Trial runs of our Claude Code modernization workflow are turning up bad changes. We just patch each one by hand, right?**

No, fix the workflow that produced them. Anthropic's guide "How to prepare for AI-driven code modernization projects" states it directly: "You should modify the workflow, not each change, when issues surface." The advice applies while the agentic workflow is being refined on small parts of the codebase. According to the guide, the goal of this stage is confidence in two outcomes once the work is scaled. Changes will meet the certificate (the conditions for being considered correct) almost everywhere, and reviewers will be comfortable merging under the promotion policy (the tiered review path, agreed in advance, that takes certified changes into production).